ARRAYFORMULA, FILTER, MAP and simple scalar formulas are the options one Claude marketplace skill draws on for spilling formulas in Google Sheets. The skill is meant both for designing such formulas and for troubleshooting them. It ships in Automations.app's plugin Google Sheets Skills - Automations.app, where it is listed as `google-sheets-array-formulas`.